You handle terms, bucket and workspaces once, at the start, no matter which route you take afterward. Routes only diverge later, according to who holds the key and the safety data bucket (you or the customer) and whether your product is promptable, that is, whether end users get open-ended output from open-ended prompts. This shared starting point is the organization setup for Enterprise Frontier Safeguards (EFS) for customer traffic, which is in beta and available to companies that Anthropic has approved to offer it.